A freelance advertising specialist is taking on her first client who spends on Quora. She wants to know which parts of the work a Claude add-on could cover before she installs one. The Quora Ads Optimizer - Automations.app plugin in the Claude marketplace includes six skills, each aimed at one part of running Quora Ads. The `quora-ads-account-review` skill audits accounts, and `quora-ads-bidding-pacing` diagnoses bids, targets and pacing. Planning belongs to `quora-ads-campaign-plan`, while `quora-ads-contextual-targeting` handles the choice among Question, Topic and Keyword Targeting. Measurement through Quora Pixel and CAPI is reviewed by `quora-ads-conversion-measurement`, and `quora-ads-creative-brief` drafts and reviews text, image and video concepts. With the six names in front of her, she can match each one to a task on the client's list.